**Download and project folders in the Claude Science desktop app**

**Download** on an artifact saves a copy of it from the closed Claude Science desktop app, which is one way to preserve work before deleting the data folder (`~/.claude-science`, or `%USERPROFILE%\.claude-science` on Windows). Copying a project's folder from inside the data folder is the other. Conversations aren't part of a project's folder; each can be saved as a JSON file. Keeping all conversations in the app means leaving both the data folder and the folder under **Settings > Storage > Data location** undeleted.